**My service account key is scoped to the whole organization. Why can't Terraform create an agent with it?**

A personal or service account key scoped to the organization can't manage Claude Managed Agents resources through the Anthropic Terraform provider unless the provider block sets `workspace_id`. With that argument, the key acts in the named workspace:

```hcl
provider "anthropic" {
  organization_id = "00000000-0000-0000-0000-000000000000"
  workspace_id    = "wrkspc_00000000000000000000000"
}
```

If the key can't use that workspace, the provider stops with an error. Other limits remain on the Claude API. Such a key can't manage service accounts, workspace service accounts or federation resources, which need an `org:admin` token. Managing workspaces with it requires that its user or service account has the admin organization role.